**When a re-fetched page looks out of date**

Hana edits her company's status page, publishes a fix and asks Claude Code to read the page again. Claude reports the old wording. Her workaround has been to wait a quarter of an hour before asking a second time.

The likely cause is the session URL cache of WebFetch, the Claude Code tool that fetches web pages. The cache has a TTL (time to live, or how long an entry is kept) of 15 minutes by default.

Claude Code 2.1.233 (August 14, 2026) added the `CLAUDE_CODE_WEBFETCH_CACHE_TTL_MS` environment variable to configure that TTL. Hana sets it to a shorter duration before starting a session in which she edits and rechecks pages. The release left the default unchanged, so anyone who doesn't set the variable keeps the 15-minute cache.